Circleback is a plugin listed in the Claude plugin marketplace, where it is described as a "conversational context integration." It brings four kinds of a user's own records directly into Claude Code: meeting notes, transcripts, emails and calendar events. The listing's one-line summary says that the plugin lets a user search and access meetings, emails, calendar events and more.